After the logs are read, the code is reviewed and any approved baseline run is timed, an investigation of a slow Claude API workload has one thing to deliver. It must say which portion of the wait is biggest and show what supports that conclusion. Stated formally, the outcome is naming the largest term of the latency equation, the breakdown of a task's wait into parts, with the evidence attached.